Claude produces a weekly sales chart for a bakery's reporting dashboard by running code, and its reply says the chart was saved. The Go developer has tried pulling file names out of the reply text in order to find it.

The response already lists the files. With the code execution tool in the Anthropic Go SDK (`CodeExecutionTool20260521Param`, non-beta, on `client.Messages.New`), output arrives as a `BashCodeExecutionToolResultBlock`. Files Claude wrote appear in `b.Content.Content`, and each entry carries one `FileID`. Because `b.Content` is a union, the type check comes first:

```go
case anthropic.BashCodeExecutionToolResultBlock:
    if b.Content.Type == "bash_code_execution_result" {
        for _, output := range b.Content.Content {
            fileIDs = append(fileIDs, output.FileID)
        }
    }
```

Each ID can then be passed to `client.Files.Download(ctx, id, anthropic.FileDownloadParams{})`, which returns an `*http.Response` whose `Body` holds the file.